To process an event, a listener in Anthropic's Email Agent Demo needs the message itself and an object for taking actions. The listener-creator skill's template supplies both as parameters in the signature `export async function handler(email: Email, context: ListenerContext): Promise<void>`. The file gets those types from one line at the top, `import type { ListenerConfig, Email, ListenerContext } from "../types";`, which also brings in the type used for the listener's `config` export.